Oleg handles customer success at a workflow automation company. His customers pay Anthropic directly for the Claude calls his product makes, but before account reviews he still needs to know how heavily each one uses the product and which models they run.

Linked billing on the Claude Platform, the beta feature that lets end customers pay for Claude API usage without sharing an API key, gives platforms this view. For each linked customer, the platform can get three things: request count, token usage and models used. There are two ways to reach them. Oleg can look in Console before a call. If his team wants the numbers inside its own reporting, an engineer can pull them programmatically with the Usage and Cost Analytics API, which is also in beta.